**`This user profile already has an active connection`: stay or move**

`This user profile already has an active connection` begins the description of `user_profile_already_linked` when the profile an app sent is linked to another Claude organization. In Claude Platform OAuth linked billing (beta), the person might be signed in to an account that can't approve for that organization. Unlinking stops billing the profile's customer, so ask first whether they want to move.

- **Stay:** Keep the connection. If an approval is still needed, someone with the Admin or Billing role in the linked organization approves with the same profile.
- **Move:** Follow the procedure for moving a customer to another organization.